**Each async Claude reply gets saved to our database inside a callback. Can I swap out the SDK's threads for that, and what's the catch?**

You can, with the `completionExecutor` builder method in the latest version of the Anthropic Java SDK. It replaces the executor that runs callbacks chained with methods such as `thenApply`, and it is intended for callbacks that block:

```java
AnthropicClientAsync client = AnthropicOkHttpClientAsync.builder()
    .fromEnv()
    .completionExecutor(Executors.newVirtualThreadPerTaskExecutor())
    .build();
```

This example needs Java 21 or later, and `Executors.newCachedThreadPool()` is the option for earlier versions. The catch is shutdown: if the executor is an `ExecutorService`, closing the client shuts it down. Dedicate it to this one client, and don't share it with other clients or the rest of your application.